The local session list and the local session messages endpoint, the two paginated local session endpoints of the Claude Platform Compliance API, share one error for any `page` value they cannot decode, a 400 `invalid_request_error`:

```text
The page parameter is not a valid cursor for this request.
```

Causes include a token truncated or altered after storage, and one issued by a different endpoint or under a different parent organization. Resend the unmodified `next_page` value to the endpoint and session that issued it.